**Chat UI sits blank until Claude finishes. Is polling the fix?**

*My app calls the Claude Messages API over plain HTTP, and users stare at a spinner until the whole answer lands. I assumed I'd have to poll for partial output.*

Polling isn't needed. Add `"stream": true` when you create the Message, and the API sends the response incrementally as server-sent events (SSE) while it is being produced.

```json
{
  "model": "claude-opus-5-6",
  "max_tokens": 1024,
  "messages": [{"role": "user", "content": "Hello"}],
  "stream": true
}
```

The stream isn't limited to visible prose. It delivers deltas, meaning incremental updates to the response content, for text, for tool use, and for thinking. Your UI can render the text deltas as they come in.